**Turning off syntax highlighting in Claude Code**

Someone who wants diffs, code blocks, and file previews in Claude Code shown without syntax highlighting can get that from a single environment variable. All three kinds of output are covered from v2.1.339 onward; earlier versions apply the switch to diffs alone. The value to use is `false`, and the variable is named `CLAUDE_CODE_SYNTAX_HIGHLIGHT`. Placing it under the `env` key of a settings file makes it apply every time `claude` runs:

```json
{
  "env": {
    "CLAUDE_CODE_SYNTAX_HIGHLIGHT": "false"
  }
}
```